**Need a known input/output pair to unit-test my Claude image pre-resizer, plus how to apply it with Pillow.**

Use an A4 scan of 1075×1520 pixels. With the standard-tier defaults of Anthropic's reference Python helper, which calculates the size Claude resizes an image to, the expected answer is `(924, 1307)`:

```python
import math


def count_image_tokens(width, height):
    return math.ceil(width / 28) * math.ceil(height / 28)


def resized_size(width, height, max_edge=1568, max_tokens=1568):
    def fits(w, h):
        return (
            math.ceil(w / 28) * 28 <= max_edge
            and math.ceil(h / 28) * 28 <= max_edge
            and count_image_tokens(w, h) <= max_tokens
        )

    if fits(width, height):
        return (width, height)
    if height > width:
        resized_h, resized_w = resized_size(height, width, max_edge, max_tokens)
        return (resized_w, resized_h)

    aspect_ratio = width / height
    lo, hi = 1, width
    while lo + 1 < hi:
        mid = (lo + hi) // 2
        if fits(mid, max(round(mid / aspect_ratio), 1)):
            lo = mid
        else:
            hi = mid
    return (lo, max(round(lo / aspect_ratio), 1))


print(resized_size(1075, 1520))  # (924, 1307)

# With a Pillow image object:
# image.resize(resized_size(*image.size))
```

Both sides are below 1,568 px, yet the scan costs 39 × 55 = 2,145 visual tokens, more than the standard tier's 1,568. The helper only returns dimensions, so the resize itself is left to your image library. A high-resolution-tier model, with a 4,784-token budget, would leave this scan at its original size.